A radio station's playlist tool starts agent runs from two places in its Rust code. The developer notices that the older path turns on a tool option that the newer path lacks, and he wants the two to match. His first guess is to pass a plain `true`.

The option is async tools, set when a Claude Managed Agents session (beta) is created. In the Anthropic Rust SDK, the value for `.async_tools(...)` on `SessionCreateParams` is `BetaManagedAgentsSessionAsyncToolsParams::enabled()`. The type is imported from `anthropic::types::beta::sessions`, the module that also holds `SessionCreateParams`:

```rust
use anthropic::types::beta::sessions::{
    BetaManagedAgentsSessionAsyncToolsParams, SessionCreateParams,
};

let params = SessionCreateParams::builder()
    .agent(&agent_id)
    .environment_id(&environment_id)
    .build()
    .async_tools(BetaManagedAgentsSessionAsyncToolsParams::enabled());
let session = client.beta().sessions().create(params).await?;
```

The call is chained after `.build()`, once the IDs of the existing agent and environment are in place.